Somewhere in a very long run, an agent that builds crossword puzzles used the wrong word list. The developer wants to find each place where one tool was called and send only those parts to a teammate.

The transcript in the Console session viewer for Claude Managed Agents handles both steps. It is open to Developers and Admins under **Managed Agents**, then **Sessions**, in the Console sidebar. The transcript is grouped by model request, showing thinking, tool calls with their inputs and results, and streaming text.

He types the tool's name into the **Filter events** box, which matches on ID, type, tool name or text. Pressing Enter steps from one match to the next. To share, he copies the transcript or downloads it as JSON. When a filter is active the export is filtered as well, so he leaves it on for the teammate's copy.